`result.result.message` holds the response message for a `"succeeded"` result from the Claude API's Message Batches API in the Anthropic Python SDK. The message's `content` is made of blocks, each with a `type`. A `next(...)` expression picks the first block of type `"text"` and gives an empty string if there is none. The code assumes an `anthropic.Anthropic()` client and an existing `message_batch`.

```python
for result in client.messages.batches.results(message_batch.id):
    if result.result.type == "succeeded":
        msg = result.result.message
        text = next((b.text for b in msg.content if b.type == "text"), "")
        print(f"[{result.custom_id}] {text[:100]}")
```